Staff at a nonprofit housing agency are about to start handing longer jobs to their assistant, and the operations manager wants to know what levers she has if usage climbs faster than she planned.

Her concern has a basis. Anthropic notes that, depending on the task, agentic work in the unified Claude experience (Claude chat and Claude Cowork combined, generally available for Claude Enterprise since October 23, 2026) can use more tokens than a quick chat. Claude Enterprise admins have four controls for managing that usage:

- Efficient mode, which keeps the unified experience on Sonnet and Haiku models.
- Model entitlements, which set the models each role can use.
- Spend limits at the organization, group, and member level.
- Pooled group budgets, one shared monthly amount for a group.